Overnight, a scheduled job was supposed to put Claude on every PC in a school district's computer lab. Helen, the IT technician, had configured it to run the installer with elevated rights, nobody signed in, and the `--exe` flag. In the morning the machines had no app.

Claude Desktop v20.24353.0 (2027-01-05) changed Claude Setup, the app's installer, on Windows when it's run with `--exe`. As administrator, it stopped installing in three cases: in a scheduled task without a desktop, on another account's desktop, and as SYSTEM. Helen's job matched the first case, and switching it to the SYSTEM account while keeping the flag would match the third.

The way forward is to run Claude Setup as SYSTEM without `--exe`. That installs the package for everyone, which suits lab PCs shared by many students.